**Which Claude API method answers POST on a workspace member's path?**

A POST request sent to the following URL assigns a new workspace role to the User identified at the end of the path:

```
https://api.anthropic.com/v1/organizations/workspaces/{workspace_id}/members/{user_id}
```

Read left to right, the path goes from organizations to workspaces, then to one Workspace, its members, and one User. That combination of verb and path is the Claude API's Update Workspace Member endpoint, which is in beta.